An operations manager at a hotel group keeps adding instructions to her assistant's system prompt: one block for refunds, one for group bookings, one for a holiday procedure used twice a year. The prompt is now enormous, and most of it is irrelevant to any given request.

Anthropic's April 2026 agent harness article argues that pre-loading prompts with task-specific instructions does not scale across many tasks. Every token added depletes Claude's attention budget, and pre-loading rarely used instructions is wasteful.

The article's answer is to give Claude access to skills. Each skill has YAML frontmatter, a short description that is pre-loaded into the context window and gives an overview of the skill's contents. The full skill can be progressively disclosed: if a task calls for it, Claude calls a read file tool to load it. Her holiday procedure would then occupy only a short description until needed.